**The total input formula for cached requests**

The formula below gives the full input size of a Claude API request that uses prompt caching. It adds tokens read from the cache, tokens written to it, and tokens after the last breakpoint.

```text
total_input_tokens = cache_read_input_tokens + cache_creation_input_tokens + input_tokens
```

Take a request with 100,000 tokens read, 0 written and a 50-token user message after the breakpoint. The sum is 100,050, although the `input_tokens` field alone shows 50.